**Q: I pointed my script at `api.anthropic.com` to read our Claude for Government audit events. Wrong place?**

Yes. The Claude for Government Compliance API is served from the Claude for Government service hostname, which is the same host you use to reach the admin portal. Your Anthropic representative can confirm it if you're unsure.

```http
GET https://<claude-for-government-host>/gateway-api/v1/compliance/activities?since=<start-time>&limit=500
x-api-key: <your-compliance-api-key>
```

Check your network setup as well. If your network enforces a tenant restriction, that same restriction applies to Compliance API requests.